**Why MCP SDK tiers carry deadlines**

Clear expectations for the people who use an SDK, goals that maintainers can measure, and flexibility through progression between tiers were the benefits that justified putting timelines into the Model Context Protocol (MCP) SDK tier requirements. Community members had objected to rigid timelines, and the design acknowledged that objection while keeping the deadlines, such as the six months a Tier 2 SDK has to implement new protocol features. SEP-1730, created on 2025-10-29 and titled SDKs Tiering System, called these its time-based commitments.